**Where Claude Code finds MCP servers: Desktop and the CLI**

Claude Code runs in two forms on a computer: the Code tab of the Claude Desktop app and the standalone command-line interface (CLI). Both can use MCP servers, which connect Claude to external tools, but they don't gather them from the same places.

A local Code tab session draws on three files. It loads servers from `~/.claude.json` and `.mcp.json`, which it shares with the CLI, and also from `claude_desktop_config.json`, the file that holds the MCP servers of the Claude Desktop chat app. Servers from that third file reach other environments too. They load in a WSL session unless the session lacks connectors, and there they run on Windows. In an SSH session, most of them start on the remote machine.

The standalone CLI doesn't load servers from `claude_desktop_config.json`. On macOS and WSL, one command copies them into `~/.claude.json`:

```bash
claude mcp add-from-claude-desktop
```

Adding something new also differs. CLI users add a server with the `claude mcp add` command or a `.mcp.json` file, and manage plugins with `/plugin`. Desktop users add servers through the Connectors UI, which covers local and SSH sessions, or through the shared configuration files, and they handle plugins in the Plugin manager UI.

Desktop may run several copies of a `claude_desktop_config.json` server at the same time, such as one for chat and another for Cowork (the part of the app for longer agentic work) and the Code tab. A server that relies on a fixed port, a lock file, a data file, or background sync has to tolerate those parallel copies.